**`-r` / `--raw-output` in the `ant` CLI**

`--raw-output`, short form `-r`, is a global flag of `ant`, the Claude API's command-line tool. It prints string results without surrounding quotes, like `jq -r`. Paired with `--transform`, which selects a field by GJSON path, it yields a value ready for a shell variable, such as the ID of a new beta agent:

```bash
AGENT_ID=$(ant beta:agents create \
  --name "My Agent" \
  --model '{id: claude-opus-5-6}' \
  --transform id --raw-output)
```